**Can a wrapped MCP tool return any content type?**

*Planning stage. I assumed that whatever MCP can return reaches the agent intact. One tool hands back a recording, another a resource link. Any catch?*

Both of those would reach the agent as errors. In Claude Managed Agents (beta), a self-hosted sandbox worker that wraps an MCP server as custom tools posts each server response as a `user.custom_tool_result`, the event that answers the agent's tool call. Some MCP content has no tool result equivalent, and such content surfaces as an error. Audio blocks and resource links are two examples.

Check what each tool returns before you declare it. A tool whose output is content of this kind produces an error even when the MCP server itself reported no failure.